Every evening, a freight company's tool sends the day's driver notes to Claude as a bulk job, and a dashboard shows the summaries. The developer wrote a watchdog that declares the job dead after 30 minutes, and it keeps raising alarms for jobs that later finish normally.

The watchdog is tighter than the timing of the Message Batches API, Claude's asynchronous way to process Messages API requests at half price. Most batches complete within 1 hour, and the maximum processing time is 24 hours. A batch still running at 30 minutes is therefore unremarkable. The developer should plan around an hour as the usual case and let the schedule tolerate up to 24 hours. With the Python SDK, the reliable signal of completion is `client.messages.batches.retrieve(message_batch.id)` returning a batch whose `processing_status` is `"ended"`.